**I assume the customer stories in Anthropic's life sciences AI guide are just testimonials with no numbers. True?**

Not according to Anthropic's description. "Real results," the fourth part of The Enterprise AI Transformation Guide for Life Sciences, gives before-and-after numbers from four organizations. Every customer example follows the same outline: the challenge the organization faced, what it built on Claude, and the measured outcome. Anthropic says those outcomes are reported across documentation time, analysis speed and submission quality.